Tomasz manages Claude Enterprise for a publishing house. A company-owned style-checking add-on is giving odd results, and he wants staff to stop using it for a few weeks while it gets fixed. His first idea is to delete it and upload it again later.

Deleting is the wrong tool here, because the Plugins API's Delete Plugin endpoint (`DELETE /v1/organizations/plugins/{plugin_id}`) is permanent: it removes every version, and an organization-owned Plugin's installation settings go with it. To take an organization-owned Plugin out of use reversibly, Tomasz should set its organization-wide installation setting to `not_available` instead. One more step is needed. Group settings override the organization-wide setting for their members, so if the editorial group has its own setting for this Plugin, he must remove or change it. Otherwise the group's setting keeps applying to those editors.